Searching and navigating documentation, managing projects and deployments, and analyzing deployment logs are three separate tasks, and one Claude marketplace listing says they can be done "all in one place." That claim belongs to the entry for the Vercel connector. The server it describes is Vercel MCP, Vercel's official MCP server, which users can add to Claude from the marketplace.